Base prices on Claude Platform are given as input / output per million tokens (MTok):

| Model | Input / output |
| :---- | :---- |
| Claude Haiku 5.5 | From $0.10 / $0.50 |
| Claude Haiku 4.5 (legacy) | $1 / $5 |
| Claude Sonnet 5.6 | $2 / $10 |
| Claude Opus 5.6 | $4 / $20 |
| Claude Fable 5.2 | $8 / $40 |

Requests sent through the Batch API are 50% off these rates.